Sorting Claude Compliance API activities into "done by Anthropic" and "done by our users" does not split cleanly on actor type. Work that Anthropic performs on behalf of a claude.ai or Claude Console user can be attributed to that user as `user_actor`. Automated background jobs with no user or customer credential show as `system_actor`, whose `service` field names the process when known and can be null. Actions Anthropic takes on the organization, such as through internal tooling, show as `anthropic_actor`, where `email_address` never holds a value other than `null`.